**Comparing a top tier at low effort with a lower tier at high effort**

Which costs less on a given eval: a stronger Claude model at low effort or a weaker one at high effort? Grid position alone cannot answer that, because the measured cost ranges of separate tiers can overlap. Only a comparison that holds the tier constant has a dependable answer, and there more effort means more cost. In a model × effort grid, cost ordering is reliable inside a row and uncertain across rows.